**Q: AR control account doesn't tie to the aging. Usual suspects?**

The reconciliation skill in Anthropic's finance plugin lists five common causes when a general ledger (GL) control account differs from its subledger, and accounts receivable versus the AR aging is one such pairing. Someone may have posted a manual journal entry to the control account without it reaching the subledger. Subledger transactions may not have interfaced to the GL yet. Batch posting can create timing differences. A reclassification may have been booked in the GL with no matching subledger adjustment. Lastly, there may be system interface errors or failed postings.